`/employment-legal:leave-tracker`, a skill in Anthropic's employment-legal plugin, opens its instructions by directing Claude to an agent of the same name. The first step reads: "Load the `leave-tracker` agent and run the full workflow." The skill thus serves as the entry point, and the check of open employee leaves is carried out through the `leave-tracker` agent's workflow.